**Q: I saw a €2.8M number for Rohlik Group and Duvo. That's from speeding up processes Rohlik was already running regularly, isn't it?**

A: Not according to Anthropic's case study on Duvo, the startup whose Claude-based agents work for the online grocer Rohlik Group. The €2.8M+ in annualized savings, reached across three months, came from processes that had never been systematically run. It grew from a first-week result of €1.45M in annualized savings. Olin Novák, CRO at Rohlik Group, said of that initial result: "That was one process. We're now running dozens."